A district science coordinator wants to see quickly what the supports for struggling students and the extension for advanced students are based on, without rereading full standards text several times.

The Three-Dimensional Map in the science teacher plan of Anthropic's `k12-lesson-differentiation` skill shows this in five bullets. The science and engineering practices (SEPs) and crosscutting concepts (CCCs) appear by name, each with a gist of at most 10 words. The disciplinary core idea (DCI) is brief. The conceptual prerequisite grounds the Below-tier scaffolds, and the Forward PE (the next Performance Expectation in the progression) grounds the Above-tier extension. Both are given as a code plus a gist of at most 10 words.

The skill's density rule applies here: the lesson's Performance Expectation appears verbatim exactly once, in the plan's header, and full standard text is never re-pasted in the map.